Does the word "legacy" mean that calls to `claude-fable-5-1` on the Claude API have stopped working? It does not. The model behind that ID remains available, and Anthropic will not retire it before September 1, 2027, one year after its release on September 1, 2026. A newer Fable model, Claude Fable 5.2, has become the current one, and Anthropic suggests that developers consider moving to it. This combination, still running but no longer current, is what the status Active (legacy) records for Claude Fable 5.1.